**Programs** is the heading in Anthropic's Verification Portal, at https://portal.anthropic.com, under which an approved company finds **Enterprise Frontier Safeguards** (EFS, in beta). The company should first read what getting access changes. It then opens the program, clicks whichever setup button appears, such as **Finish setup**, and answers how each of its organizations is used. Those answers follow the setup guide's definitions of internal use and customer use, and a company can't undo selecting **Customer use** on its own.